Reviewing `feature-branch` of a repo, with the files at `/workspace/repo`, requires three settings when a Claude Managed Agents session is created over raw HTTP (beta `managed-agents-2026-04-01`). The location goes in `mount_path`. The GitHub token, a value such as `ghp_...`, goes in `authorization_token`. The branch goes in `checkout`, written as an object with a type and a name.

```json
"resources": [
  {
    "type": "github_repository",
    "url": "https://github.com/owner/repo",
    "mount_path": "/workspace/repo",
    "authorization_token": "ghp_...",
    "checkout": { "type": "branch", "name": "feature-branch" }
  }
]
```

All three belong to the `github_repository` resource, which `POST /v1/sessions` accepts for mounting a repository.